**Q: To keep things stateless, I call `POST /v1/user_profiles` with the same `reference_id` every time a customer logs in, expecting the existing record back. Why do I keep seeing new IDs?**

That Claude API endpoint isn't idempotent. Each call produces a brand-new user profile, and a `reference_id` (your own ID for the end customer) that matches an earlier one doesn't change this. Your login flow is creating duplicates.

Create the user profile once per end customer, ahead of the first request that will carry its ID. Onboarding is a common spot for the call. Then store the returned `uprof_` ID on your customer record and read it from there for later requests.